**In the Cookbook's SQL example, Claude connects to the database and fetches the rows itself, doesn't it?**

No. In the Claude Cookbook notebook "How to make SQL queries with Claude", Claude (`claude-opus-5-5`) only writes the SQL, working from the schema and question in the prompt. The application's Python code executes it with `sqlite3`, prints the rows, and closes the connection:

```python
results = cursor.execute(sql_query).fetchall()
for row in results:
    print(row)

conn.close()
```

`sql_query` is the string of SQL that Claude generated, `conn` is the connection to the SQLite test database `test_db.db`, and `cursor` comes from `conn.cursor()`. For the notebook's Engineering question, the loop printed `('Jane Smith', 75000)` and `('Emily Brown', 80000)`. Remember to call `conn.close()` once you're done with the database.